# Looking more than once: how Claude Fable 5.1 handles complex images

A dense chart packs axis labels, legends, overlapping series and footnotes into one picture. Claude Fable 5.1 performs best on inputs of this kind when it is allowed to work in rounds: it analyzes the image, crops the part that matters, and visually verifies that what it read is really there. The process can repeat several times before the model answers.

## Why cropping matters

A cropping tool takes a region that the model selects and returns it cut out and enlarged. Consider a line chart whose legend is printed in tiny type. After requesting that corner of the image, Claude Fable 5.1 receives a magnified view and can study the entries in more depth. Cropping also scales test-time compute, meaning the computation spent while producing an answer, with image tokens: the enlarged views give the model more visual material to process on the details in question.

## The full setup

The complete benefit of iterative inspection comes from running Claude Fable 5.1 as an agent, a loop in which the model calls tools and acts on what they return. The agent is connected to a container that has two things in it:

- the raw images or videos to be examined, and
- basic image-processing libraries, such as PIL and OpenCV.

With the original files and these libraries at hand, the model can go back to the media as its analysis develops, isolating the legend in one round, a cluster of data points in the next, and then checking its reading against the image before it replies.